**Q: My understanding is that a hosted agent is a black box: I kick it off and see nothing until it finishes. Is that how Claude Managed Agents behaves? I'd love to show progress in my UI.**

You don't have to wait for the end. Claude Managed Agents streams every tool call of a session (a single agent run) back to your application in real time through the event stream. Your interface can display those calls, and users can watch the work as it happens. Picture a Kanban board where a ticket starts a website optimization session: while Claude runs the audit, compresses images, inlines CSS and defers scripts, each tool call shows up on the board.